**"Failed to create egress credential" in Claude Tag**

"Failed to create egress credential. Check your inputs and try again." is an error that can appear when saving Claude Tag's custom connector form. The message doesn't name the cause. Start with two checks, then save again. First, compare each host in **Allowed websites** against the host rules for that field. Second, if the credential type is **OAuth 2.0 JWT bearer**, confirm that **Private key (PEM)** holds a PEM-encoded RSA private key without a passphrase.